Years of fixing laptops taught Dana, an IT technician at a dental group, to remove software completely before installing it fresh. When Claude in the company Slack reports a missing permission and asks for a reinstall, her first instinct is to uninstall the app and start clean.

For Claude Tag, she should skip that removal. Reinstalling or re-approving the Claude Slack app to grant missing permissions installs over the app already in the workspace, and the existing settings carry over. As a Slack workspace admin, Dana leaves the current app in place, opens Claude for Slack at `claude.com/claude-for-slack`, clicks **Add to Slack**, and approves the consent screen that lists the added permissions. The same no-uninstall rule holds for the out-of-date installation message and for the missing `users:read` permission message.